**Skip all approvals is missing from the mode list in Claude Desktop on 3P. How do I enable it?**

We're on 20.3155.0, which should be new enough. I checked in a chat.

**Answer:** Two things explain it. First, the **Skip all approvals** mode, in which Claude acts in a task without asking the user and without safety classifier review, is off by default. An administrator has to set the managed-configuration key `skipApprovalsEnabled` to `true`. Second, a chat is the wrong place to look. Once the key is `true`, users can choose the mode for tasks and scheduled tasks in the Claude tab, but chats and project chats can't use it. Code sessions don't follow this key either. Your version meets the requirement of 20.3155.0 or later. Enable it deliberately, since the mode can put your organization's data at risk.